Running a Zoom Meeting SDK bot headless on Linux starts from an official sample, according to the bot-authentication reference in the partner-built Zoom plugin (anthropics/knowledge-work-plugins). In its `sample.config.toml`, `[credentials]` holds `client_id` and `client_secret`, while `[meeting]` holds a `join_url` or, alternatively, `meeting_id` plus `password`. An optional `zak_token` (Zoom Access Key) serves authenticated joins, and an optional `obf_token` (On-Behalf-Of) serves external meetings. Cloning comes first and Docker starts the bot once it is configured:

```bash
git clone git@github.com:zoom/meetingsdk-headless-linux-sample.git
docker compose up
```

The repository is `zoom/meetingsdk-headless-linux-sample`.